**Q: What exactly is "Email Design & Copy - Automations.app", and what do I have to give it to get started?**

Email Design & Copy - Automations.app is a plugin listed in the Claude marketplace on claude.com. Its listing describes it as "Email design, email copy, and an email writer in one pack," so layout and wording come from the same plugin. The starting input is a website URL. You can add a brand kit, but that part is optional. From those inputs the plugin creates subject lines, preheaders (the preview text that accompanies a subject line), calls to action and responsive email HTML, meaning HTML that adapts to different screen sizes.